Anthropic's region-specific channels serve Claude users in the EU, the UK and Australia. "Designated point of contact for users in the EU" explains how to find the single point of contact under the DSA. "Report a concern" tells UK users how to report non-compliance with UK OSA duties, including illegal content safety duties, content reporting obligations, freedom of expression and privacy, or use of proactive technology by Anthropic in breach of its Terms of Service. "Report a Concern: Australian DIS Standard compliance" covers reporting non-compliance with the DIS Standard.